The logs of a Ruby worker that triages support emails with Claude say only that a request failed. The on-call developer can't tell whether the network dropped or the service rejected the call, and wants the real reason recorded.

The Anthropic Ruby SDK raises a subclass of `Anthropic::Errors::APIError` in two situations: when it can't connect to the Claude API, and when the API returns a 4xx or 5xx error response. For connection failures and timeouts, `Anthropic::Errors::APIConnectionError` and its subclass `APITimeoutError` have a `cause` that holds the underlying exception:

```ruby
anthropic = Anthropic::Client.new
begin
  anthropic.messages.create(
    max_tokens: 1024,
    messages: [{role: "user", content: "Triage this email."}],
    model: :"claude-opus-5-6"
  )
rescue Anthropic::Errors::APIConnectionError => e
  puts e.cause
rescue Anthropic::Errors::APIError => e
  puts e.class
end
```

Because `APITimeoutError` inherits from `APIConnectionError`, the first `rescue` also catches timeouts, and the log shows why the connection failed.